### Why is `auth` smaller in the response than in my request?

*Possible bug? I added a Google service account credential to a Claude Tag Bundle, and the returned `auth` has `scope` but no `key`. Did the key get dropped?*

No bug. Claude Tag API responses leave every secret field out of a credential's `auth`. For `gcp_service_account_key`, the secret is `key`. For `bearer`, it's each header's `value`, and for `basic`, both `username` and `password` are omitted. Non-secret fields such as `scope` and a header's `name` still appear. A missing secret also doesn't signal a partial save, because the API stores nothing when it refuses any field of an add request. The Claude Tag API is a beta feature for Claude Enterprise organizations only.